**Choosing an MCP tunnel OAuth method for Keycloak and shared metadata**

Keycloak adds its own issuer to the redirect that follows sign-in. For any authorization server that behaves this way, Claude Enterprise sign-in through an MCP tunnel should not use split metadata, the method that writes a tunnel hostname into the OAuth metadata documents. The same applies if internal clients sign in by reading the authorization server's metadata or the MCP server's protected-resource document, if one of the two is outside your control, or if you want tunnel hostnames kept out of them. All of these cases call for Tunnel OAuth configuration, which keeps the URLs in a connector setting.